When the sender of a Model Context Protocol (MCP) request wants to check on its progress and collect the result at a later time, something has to hold the execution state in between. The proposal SEP-1686, created on 2025-10-20, gave that job to a durable state machine wrapped around the request and named it a task. Requestor polling and deferred result retrieval are the intended uses. This design describes the experimental feature shipped in the `2025-11-25` specification; the draft specification moves tasks to the `io.modelcontextprotocol/tasks` extension.